**`anthropic-version` and `anthropic-beta` on List Memory Stores (Amazon Bedrock)**

`anthropic-version` and `anthropic-beta` are the two optional headers accepted by List Memory Stores (Amazon Bedrock), the beta Claude API endpoint at `GET /anthropic/v1/memory_stores`. The first takes a string. The second is typed as an array of AnthropicBeta values. Anthropic's documented example sends both of them, with these values:

```bash
-H 'anthropic-version: 2026-10-21' \
-H 'anthropic-beta: managed-agents-2026-04-01'
```